**The first event of my Claude stream has an empty `content` array, and I assumed the request had failed. Did it?**

No, that is the expected start. Every streamed Claude Messages API response follows the same four-stage flow of server-sent events:

1. `message_start` carries a `Message` object whose `content` is empty.
2. The content blocks follow. Each one consists of `content_block_start`, one or more `content_block_delta` events, and `content_block_stop`.
3. One or more `message_delta` events report top-level changes to the final `Message` object.
4. A final `message_stop` event ends the stream.

The content you were looking for shows up in stage 2, inside the deltas. Expect that there can be several blocks and more than one `message_delta`, and treat `message_stop` as the end.